# Controlling which requests Claude Tag sessions can make

To let certain network requests through, or refuse them, for every session that can use a given Claude Tag Bundle, create a network rule on that Bundle. Such a rule is called a Bundle Domain, and the beta Claude API creates one with a `POST` to `/v1/organizations/claude_tag/bundles/{bundle_id}/domains`, the Create Bundle Domain endpoint. Some traffic stays outside the rule when the environment is Anthropic-hosted: Claude's fetch tool, GitHub API requests and Git operations on GitHub are not affected. A block is not always final either, since a Bundle attached closer to the channel can override it.